# Before and after: time figures reported for Claude at IDC

Anthropic's article of October 28, 2026 on IDC Research (IDC) reports time savings both for IDC's customers, who use the technology intelligence platform IDC Quanta in Claude, and for IDC's own staff.

| Task | Before | With Claude |
|---|---|---|
| Competitor brief (illustrative customer use) | A day's worth of research | Minutes |
| Assessing a competitor's acquisition (CEO's statement) | Hours | Minutes |
| Rebuilding the internal data repository | An estimated three months | Three weeks |
| A feature reaching engineering | Months | Weeks |
| A code review | Five days | About 30 minutes |

**Customer rows.** The competitor brief covers positioning, market share, product capabilities and recent acquisitions, cited to IDC's research. The acquisition comparison comes from IDC's CEO, Lorenzo Larini, who said the job used to take a market intelligence professional hours. He described the new result as a board-ready analysis grounded in IDC's research and more than 15 billion data points, and said IDC brought Quanta into Claude because many of its customers already work there.

**Engineering rows.** Engineering was the first IDC team to adopt Claude, and the repository it rebuilt is the one IDC's analysts use for research. Features reached engineering sooner because product managers built working prototypes in Claude Code before engineering started. Engineers used Claude Code to run tests in parallel, and the article said bugs in shipped code had fallen significantly since they began using it for testing.

**A figure with no baseline.** IDC's sales team ran a tool built with Claude that reads an export from the company's CRM (customer relationship management system). In minutes, it tells each rep which deals have stalled and which are worth chasing.